To get a Python 3.11+ environment ready for building an insurance ticket classifier with Claude, a single line installs every dependency:

```
%pip install -U anthropic voyageai pandas numpy matplotlib scikit-learn
```

The `anthropic` package provides the Python client for the Claude API, and `pandas` reads the tab-separated training and test data. The `voyageai` package is installed too, although a VoyageAI API key is optional because the embeddings are pre-computed. This is the install step of "Classification with Claude", a Claude Cookbook guide published May 19, 2024.